Tomás administers his game studio's claude.ai organization. A colleague rebuilt the Linux server that executes the studio's Claude Code cloud sessions, and nobody kept a copy of the key it started with. claude.ai showed that value only once.

The server belongs to a Claude Code self-hosted environment (public beta, Team and Enterprise plans), and the missing value is its environment secret. Losing it, or wanting to rotate it, leads to the same procedure, which needs the Owner role:

1. Go to the **Cloud environments** page at claude.ai/admin-settings/cloud-environments.
2. Open the environment's **Configuration** tab and select **Issue new key**.
3. Roll the new secret out to the runners, the processes that execute sessions.
4. Revoke the old secret on that same tab.

Revocation comes last, after the rollout. If Tomás suspected a leak, he would instead use the suspected-compromise steps in the "Deploy to production" guide.